**`/gateway-api/mcp/web-search`**

`/gateway-api/mcp/web-search` is the path that, appended to an agency's Claude for Government address, must be added to any firewall or secure web gateway rule that allows web search by URL path:

```text
<Claude for Government address>/gateway-api/mcp/web-search
```

It became necessary when release 2026.11.03.1 changed how Claude Desktop and Claude Code connect to web search. Claude Desktop asked members with web search on to relaunch once after that release. After **Sign out everywhere**, a relaunch brings web search back.